**If I switch thinking `display` from `"summarized"` to `"omitted"` on the Claude Messages API, do the thinking events vanish from the stream?**

They keep coming, but they are empty. With `"omitted"`, every `thinking` block still streams one or more `thinking_delta` events, and the `thinking` string in each is blank. With `"summarized"`, those events carry a summary of the thinking:

```json
{"type": "content_block_delta", "index": 0, "delta": {"type": "thinking_delta", "thinking": "Let me solve this step by step..."}}
```

One part doesn't change with the setting: the block's last delta is a `signature_delta`, and its `signature` has to stay with the block. Your handler therefore still needs to process thinking blocks under `"omitted"`.